**How do I give Claude a new tool halfway through a conversation without losing my prompt cache?**

*Right now I put the new tool at the front of the `tools` array when it becomes relevant, and my Claude API cache hits vanish.*

Prepending the tool to the array is the likely reason the cache breaks. Avoid adding it to the array later at all. Declare it from the very first request, with this setting on its definition:

```
defer_loading: true
```

Then let tool search, the feature through which Claude finds and loads deferred tools, load it inline. One limit applies to this pattern: at least one tool must stay non-deferred, and the tool search tool itself should never be deferred.